**The stream connects but no deltas ever arrive**

A Claude Managed Agents (beta) stream that opens successfully yet only ever yields complete, buffered events such as `agent.message` points to one cause: the request for live previews was removed without an error. This pattern is the signature of a beta header that doesn't carry delta streaming, in which case `event_deltas` gets stripped instead of being refused. Because the connection itself succeeds, the total absence of `event_delta` events is the symptom to look for. Delta streaming is enabled through the `managed-agents-2026-04-01` header.